**Worked example: how Claude Code redacts managed settings in telemetry**

With `OTEL_LOG_MANAGED_SETTINGS=1`, the OpenTelemetry event `claude_code.managed_settings_resolved` (Claude Code v2.1.274 or later) gains `managed_settings.settings`, a JSON string that shows the names and shape of the resolved managed settings with values redacted. The attribute is absent on `refused` events, the ones sent when a policy stopped the session.

Suppose the managed settings hold `apiKeyHelper`, two `env` variables named `HTTPS_PROXY` and `CLAUDE_CODE_ENABLE_TELEMETRY`, and one deny rule for the `Read` tool. Claude Code exports:

```json
{"apiKeyHelper":"[REDACTED]","env":{"HTTPS_PROXY":"[REDACTED]","CLAUDE_CODE_ENABLE_TELEMETRY":"[REDACTED]"},"permissions":{"deny":["Read([REDACTED])"]}}
```

Each part follows a rule:

* **Setting names.** Claude Code builds the value from its settings schema. Declared names are exported, and an undeclared key is left out.
* **`apiKeyHelper`.** This is a string without a fixed set of options, so it is redacted, as are `model`, every URL, and every command.
* **`env`.** Map entry names such as variable names and plugin IDs stay readable, while every `env` value is redacted.
* **`deny`.** The list keeps its length of one. A rule in `permissions.allow`, `permissions.deny`, or `permissions.ask` keeps its tool name when the tool is built into this version of Claude Code or is an `mcp__` reference such as `mcp__jira__create_issue`. Any other rule becomes `"[REDACTED]"` in full.

Adding more settings would bring in further rules. Booleans, numbers, and fixed-option strings such as `permissions.defaultMode` would appear as-is, except that `sandbox.network.httpProxyPort` and `sandbox.network.socksProxyPort` are redacted. A setting with entries the schema doesn't type, such as `vimInsertModeRemaps`, would collapse to one `"[REDACTED]"`, and `sandbox.ignoreViolations` would appear as a list of its path lists without the command patterns.